**Q: As far as I know, Claude Platform never tells you the reason for a prompt cache miss, so I compare requests by hand. Still true?**

No. Claude Platform has a feature for exactly this question, called cache diagnostics. Its job is to help you find out why a request missed the prompt cache, the cache that you set with `cache_control` in the Claude API. The steps for using it are at `https://platform.claude.com/docs/en/build-with-claude/cache-diagnostics.md`; check there for any beta header that it needs before you add it to your requests. For the general rules on what invalidates the cache, as opposed to the cause of one particular miss, see `https://platform.claude.com/docs/en/build-with-claude/prompt-caching.md`.